Nigeria, China, Latin America and India's states each appear in a sample prompt for asking Claude about Global Burden of Disease data. One is a comparison, "Compare child mortality across India's states." Another concerns risk: "Which risk factors drive the most cardiovascular disease in Latin America?" A trend is the subject of "How has life expectancy in China changed over time?", and "What are the top causes of death in Nigeria?" asks about leading causes. These prompts come from the marketplace listing of the IHME GBD connector, named for the Institute for Health Metrics and Evaluation.